**Bug write-up: a download router that trusted ID prefixes (Compliance API)**

*System.* An exporter for a Claude Enterprise organization reads claude.ai chats through the Compliance API's Get chat messages endpoint, using a Compliance Access Key with the `read:compliance_user_data` scope. It then downloads whatever each message lists.

*Defect.* The exporter pooled every ID into one queue and later guessed the content endpoint from the first characters: `claude_file_` meant an upload and `claude_gen_file_` meant tool output. An assistant message like this one breaks the guess:

```json
"generated_files": [
  {"id": "claude_gen_file_01TbR8wAcCeFhJkLnPqStUvX", "filename": "requirements_summary.csv"},
  {"id": "claude_file_01Qm7RzKdTgWnYbVx3HcLpE5", "filename": "requirements_tracker.xlsx"}
]
```

Both entries (shortened here) sit in `generated_files`, yet the XLSX starts with `claude_file_`, the same prefix as the PDF in the `files` array of the user message before it. The router sent the spreadsheet to the endpoint for `files`.

*Cause.* A prefix does not identify an array. For content downloads and metadata lookups, IDs are opaque strings, and the origin of the ID decides the endpoint. The prefix has one use, which is deleting files that Claude gave a user.

*Second finding.* The exporter read `files` only on user messages. An assistant message can have `files` too, holding files that Claude gave the user from a session in the cloud, and those were skipped.

*Fix.* Each queue item now records the array name next to the identifier, and all three arrays are read on every message whatever its role. Items from `files` and `generated_files` carry the entry's `id`. Items from `artifacts` carry `version_id`. The worker calls the content endpoint that belongs to the recorded array and never inspects the string.